The variant manifest is the record that design-space-explore, a skill in Anthropic's Claude for Manufacturing plugin, produces in Step 6 after generating CAD variants in Autodesk Fusion. It follows the contract in `shared/contracts/variant-manifest.md` and has exactly the shape that the `trade-study-report` skill consumes. The manifest lists the parameters varied and the parametric check result, meaning the finding on whether those parameters actually drive the model's geometry. Each variant then gets one row with its ID, parameter values, computed properties, status and document reference.